A developer at a tutoring company updates lesson records whenever Zoom events arrive over a live connection. She has begun to ask what happens if one event shows up twice or two show up in an unexpected sequence.

Her concern matches the fifth check, event processing semantics, in the WebSockets runbook of the Zoom plugin for Claude. It gives three pieces of advice. Ordering assumptions should be handled carefully. Event handlers should be idempotent, which means that processing the same event a second time leaves the same result as processing it once. Event IDs and delivery timestamps should be logged.

The runbook's decision tree shows why idempotency matters: it traces event storms and duplicates to missing dedupe or idempotency logic. With IDs and timestamps in her logs, she has a record of which events were delivered and when.